A recycling plant's developer remembers the original installation taking an afternoon and would like to jump to the certificate part this time. The goal is a replacement deployment for Claude's connection to the truck-weighing server.

No portion is left out. To change an MCP tunnel's certificate option in Claude Enterprise, the second install follows the Helm setup or the Docker Compose setup from start to end, treated as another install of an existing tunnel.

The developer brings decisions from the earlier steps into that run: the new certificate option, another install name with a new directory, and, on Helm, any `gateway.replicaCount` picked to keep all installs within three tunnel clients (pods and hosts). The first install's removal phase continues only when this second install passes the setup page's tool call test.